**My claude.ai spend export has rows named "Private project". Is the CSV broken?**

Nothing is broken. When you use **Export CSV** on the spend by project or tag page under **Organization settings** in claude.ai, the real name appears only for projects that are open to your whole organization. Every other project has **Private project** written where its name would be.

If you exported the file to collect IDs for the beta project tag endpoints, read them from the **Project ID** column, which you get when you group by project. Don't match rows on the name, because several different projects can all display the same **Private project** label.